Claude Tag endpoints for Claude Enterprise organizations entered the Anthropic Python SDK in version 2.3.0, released on 2026-10-23. Version 2.8.0, released on 2026-11-10, expanded Claude Tag coverage in two ways: it added `reply_mode` to the Claude Tag Slack channel settings, and it added Claude Tag metrics to the analytics summaries and users reports.